**I'm still learning the data handling terms. For async tools, are ZDR and HIPAA eligibility the same thing?**

They are separate statuses, and async tools on the Messages API have a different answer for each. For HIPAA, async tools are not eligible. For zero data retention (ZDR), they are eligible, though restrictions apply to Covered Models and a message thread isn't ZDR eligible. The ZDR status does nothing to change the HIPAA one.

Async tools are the feature that lets your application answer a slow tool call right away and send its result when ready. Both statuses apply to `/v1/messages` requests that use the wait tool or tool results with `status: "running"`.